**We're scoping a move of our Claude Managed Agents app from the Claude API to Amazon Bedrock. It relies on webhooks and GitHub repos. What's missing over there?**

Both of your dependencies are affected. Among the features that Claude Managed Agents doesn't offer in its Amazon Bedrock beta are these seven:

- Credential vaults
- Dreams
- Dynamic workflows
- Fast mode
- GitHub repository resources
- Session outcomes
- Webhook notifications

The other Claude Managed Agents guides describe the Claude API, so don't assume that a feature shown in them exists on Amazon Bedrock. AWS's page "Claude Managed Agents preview availability and limitations" gives more detail on the differences and on what to use instead.